Nobody on a platform team uses the one-key shortcut their tooling lead added to a counter panel. When she asks, they say they never knew it existed, because the terminal only shows `[ Add one ]`.

The panel belongs to a Claude Code mod, a plugin whose JavaScript draws its own interface. In the terminal, a mod's default `Button` is drawn with brackets and shows no hotkey. A button with `plain: true` shows the key in front of its label. These props draw as `1: One`:

```javascript
Button({
  key: 'tab-one',
  label: 'One',
  plain: true,
  hotkey: '1',
  onPress: async () => {
    active = 'one'
    $.ui.invalidate('ui.render')
  },
})
```

She has two ways to make the key visible to terminal users: switch the button to `plain: true`, or keep the brackets and name the key in the label text herself.